For a travel newsletter, an editor's assistant agent has to discover articles about a destination and then read the promising ones in full. The developer currently pastes page text into the prompt by hand. In Claude Managed Agents, Anthropic's hosted agent service, the prebuilt toolset `agent_toolset_20260401` has one tool for each half of this job: `web_search` finds pages, and `web_fetch` reads a URL.

Each tool is switched on separately, with `enabled: true` in its own entry in the toolset's `configs`:

```yaml
type: agent_toolset_20260401
configs:
  - {name: web_search, enabled: true}
  - {name: web_fetch, enabled: true}
```

An agent that is always handed its links needs only `web_fetch`, with `web_search` left at `enabled: false`. A web tool is worth enabling when the job names something that needs it; being open-ended or general-purpose is not a reason.